**Agents as code at ABC Legal**

When ABC Legal, a U.S. legal document delivery company, first deployed Claude Managed Agents, CTO Brandon Fuller had the team define every agent as code. He regards this as the natural form for an agent. In Anthropic's August 2026 customer story he explains: "an agent is really just structured text, a prompt plus configuration, and anything that is text can live in a repository where the whole company can see it, review it, and improve it."

Five things about each agent are written into configuration files: its prompt, tool list, schedule, credentials and memory. The files are kept in a git repository alongside the company's software. A pull request, a proposed change to the repository that someone must approve, is the only route by which an agent changes. As a result, every agent has version history, code review, rollback and an audit trail.

The layout is standardized by Fuller's starter kit. Each agent occupies its own folder, containing a JSON config file, a system prompt in Markdown, deployment scripts and operational documentation. Deployment is automatic when a change is merged into the main branch. The person building an agent never has to write software: after cloning the repo and copying a starter template, the builder tells Claude Code what the agent should do and receives the config, prompt, credential store and memory.

Pull requests are also the subject of one agent's work. ABC Legal's AI Code Reviewer examines every pull request across four codebases. It runs multi-model analysis to catch security bugs, performance regressions and committed credentials, and the company's engineers now wait for its review before they merge.